"Accessing Claude with the API" is the first module of the Claude Academy course "Building with the Claude API". After an opening lesson titled "Accessing the API", it teaches getting an API key and making a request. It then continues through multi-turn conversations, system prompts, temperature, response streaming and structured data. The module finishes with the "Quiz on accessing Claude with the API".